**Stable enough to score, short enough to read**

Two pressures pull on the length of a first test set for an app built on Claude. The score should hold steady when one unreliable case flips, which argues for more inputs. The owner should actually review all the cases before approving them, which argues for fewer. A set of eight fails the first test and a set of five hundred fails the second. The range that balances them for a first eval is fifteen to a hundred inputs, expandable later.